Before adding anything new to Claude, a high school history teacher likes to know what he is agreeing to. He is about to try a tax plugin and asks which legal documents apply once he connects it.

The Intuit TurboTax listing in the Claude marketplace names two. By connecting the plugin, a user agrees to the Intuit TurboTax Terms of Service and acknowledges Intuit's Global Privacy Statement. The verbs differ: the terms are agreed to, and the privacy statement is acknowledged. Both follow from the act of connecting, so he reads the documents first.

The listing links to each of them. The Terms of Service are at https://www.intuit.com/legal/terms/en-us/turbotax/online-license/, and the Global Privacy Statement is at https://www.intuit.com/privacy/statement/.